A team lead's Claude role changed overnight, and the identity administrator suspects that someone edited the rules tying directory groups to roles. He wrote a script to print the old and new rules from the activity history, but it finds nothing to print.

The Claude Compliance API confirms that the edit happened without showing its contents. The activity type `org_sso_group_role_mappings_updated` records that the organization's single sign-on (SSO) group role mappings were updated:

```
GET /v1/compliance/activities?activity_types[]=org_sso_group_role_mappings_updated
```

The activity has only the common fields `type`, `actor`, `id`, `created_at`, `organization_id` and `organization_uuid`. The mappings themselves are not included, neither before nor after the change. His script can report that an update took place, along with its `actor` and `created_at` values, but he has to learn what was edited some other way.